Cost worries the maker of a board-game rules assistant. Each session carries a long rulebook and many turns, and players add expansion packs that need their own lookup tools. Reprocessing the whole conversation for each expansion would waste the cached prefix.

Defining the tool in a message avoids that. On the Messages API, with the `inline-tools-2026-09-15` beta header, the new definition travels in a `tool_addition` block inside an appended `role: "system"` message. Neither `tools` nor any earlier message changes, so the prompt cache hits and only the appended message is processed as new input.

One condition applies to this beta feature: `tools` must contain at least one non-deferred tool, meaning one declared without `defer_loading: true`. That tool keeps the start of the rendered prompt stable when a definition arrives later. A tool search tool counts as non-deferred, so it can fill the role.